**Q: I opened Claude Code and my plugins were still on the old version. When does it actually check for plugin updates?**

Claude Code's plugin auto-update pass runs in an interactive session, and it starts counting from your first message. Once you send that message, Claude Code waits a random delay of up to ten minutes. It then refreshes each marketplace (the catalog a plugin is installed from) that has auto-update turned on, and updates the plugins installed from those marketplaces on disk. Marketplaces with auto-update off aren't part of this pass. The update changes files on disk, so to use the new versions in the session you already have open, run `/reload-plugins`.